Kwame built a nightly job that visits the directories his clone script created during the day and collects whatever files the sessions left there. Some mornings the directories are missing.

His runners serve a Claude Code self-hosted environment (public beta on Team and Enterprise plans), and the clone script is the `checkout` lifecycle hook, which leaves a working tree at `CLAUDE_RUNNER_CHECKOUT_PATH`. That location comes with no promise once the session is over: the runner can remove, move, or leave the checkout path after a session ends. A job that expects to find it later, or expects it to be gone, is unreliable.

Kwame should move the collection into the `post-session` lifecycle hook, which runs after the Claude Code child process has exited and before the runner tears the workspace down. It finds the session's working trees in `CLAUDE_RUNNER_WORKSPACE_PATHS`, a colon-separated list of absolute paths.